**Commentary on a token bill: an illustrative Claude Opus 4.8 developer product**

The imagined product has two features: a chat-style coding assistant, and a computer use feature in which Claude Opus 4.8 checks the running application from images of the screen.

*Line one: coding chat.* This feature has many user turns per session, and Claude Opus 4.8 tends to reason more after user turns. Some of the spend is therefore buying something. In long interactive sessions that reasoning can improve the model's coding, its instruction following, and its coherence over a long horizon. It does raise token usage all the same.

The recommended response keeps the effort parameter, which trades capability for speed and cost, at `xhigh` or `high` and changes the product around it. Adding autonomous features such as an auto mode, and asking users for fewer interactions, serves token efficiency and performance together.

*Line two: screen checks.* Here the variable to examine is image resolution. Internal computer use testing points to 1080p as a good balance of performance and cost on Claude Opus 4.8, so a team sending larger images has a sensible setting to compare against. Should this feature be particularly cost-sensitive, 720p or 1366×768 brings the cost lower while performance stays strong.

*Next action.* The team tests resolutions on its own screens to find the ideal setting, and experiments with effort for the computer use feature as another way to tune its behavior.